Confirm first, execute second, and execute only after an approval: that is the order for a custom tool call in Claude Managed Agents (beta) that is waiting on the application's decision. Turning such a call down takes a `user.tool_confirmation` event, as in this Python SDK example, after which the tool must stay unrun:

```python
client.beta.sessions.events.send(
    "sesn_011CZkZAtmR3yMPDzynEDxu7",
    events=[
        {
            "type": "user.tool_confirmation",
            "tool_use_id": "sevt_011CZkZcNqT9bT4Xuw6Zr3Mo",
            "result": "deny",
            "deny_message": "Use the staging project.",
        },
    ],
)
```

Calls that need this treatment are the ones whose `evaluated_permission` value is `ask`.